A detection rule written by Lukas, a security engineer at a bank, is meant to fire when someone attaches a Purview-labeled document to a Claude chat. It also fires on ordinary files with no label at all. The rule's only condition is that the result type equals `found`.

The rule reads `purview_sensitivity_labels` from Get file metadata in the Claude Compliance API (`GET /v1/compliance/apps/chats/files/{claude_file_id}`), a field giving the Microsoft Purview sensitivity labels the file had at upload. A `type` of `found` alone does not mean that the file had a label. In fact, `found` with an empty `labels` list is the only result meaning that the file had no label.

Lukas rewrites the rule to test the entries of `labels` and not only `type`. Matches remain a signal rather than proof, because the values come from unsigned text inside the file.